Switching Claude's memory off for a whole account involves a choice between Pause memory and Reset memory, the first preserving what is saved and the second erasing it for good. Both appear after clicking the same control that enables memory in the first place. A user reaches it through Settings > Your Claude, or through Settings > Memory if the older Settings layout is showing, where the toggle is labeled Generate memory from chats.